**Worked example: phone alerts on, terminal alerts off, artifacts off**

Mara runs long Claude Code tasks in a local session and steps away from her desk. She wants her phone to tell her when Claude needs an answer, she wants a quiet terminal, and she doesn't use the Artifact tool, which publishes session output as a private web page on claude.ai.

She begins with `~/.claude/settings.json`:

```json
{
  "inputNeededNotifEnabled": true,
  "preferredNotifChannel": "notifications_disabled"
}
```

The first key is a Boolean, unset by default and allowed in any settings file, that asks for a push notification when a permission prompt or question is waiting. The second key chooses the local notification, and `"notifications_disabled"` means Claude Code sends none. Had she wanted one, the terminal-specific values are `"iterm2"`, `"kitty"`, and `"ghostty"` for a desktop notification from that terminal, and `"iterm2_with_bell"` for an iTerm2 notification with the bell.

Next she opens `/config`. Because feature-flag fetching is on, she sees the **Push when actions required** row, and it shows the value from her file. Notifications follow the value saved to her account, however, and changing the row is what saves it. The row already shows what she wants, so she changes it and then changes it back. She also follows the mobile push notification setup steps and connects Remote Control, since a local session sends these pushes only while Remote Control is connected.

Still in `/config`, she turns the **Artifacts** row off, and Claude Code writes `enableArtifact` to her user settings without any hand editing. A colleague whose organization disabled the tool finds no such row: Claude Code hides it while a source other than the user's own settings keeps the tool off, because turning it on there wouldn't change anything.